**"Notes on confidentiality" in `matter.md`**

Notes on confidentiality is the last section of the `matter.md` template in the matter-workspace skill of Anthropic's claude-for-legal product-legal plugin. A matter (one client engagement) has a confidentiality level of standard, heightened or clean-team, and this section is filled in for the latter two. Cross-matter context refers to reading files across matter folders, controlled by a practice-level flag. The template's prompt reads:

```markdown
[If heightened or clean-team, describe why. Who may see matter files. Whether cross-matter context is permissible even if globally on.]
```